The maker of a language-tutoring app plans to get the new account prompt switched on in Claude, show it to three colleagues for a week, and widen it later. That staged plan won't work on the live listing.

With sign-up from your connector, a beta feature, Claude displays a dialog box offering **Continue with Claude** to people who add the connector. Once Anthropic turns that dialog box on, it can't be limited to testers.

The place for private trials is the connector's test page on claude.ai, and it should be used first. The page displays the dialog box every time someone clicks **Connect** or **Test again**, so the colleagues can repeat the flow as often as they need. Using the test page doesn't start a review by Anthropic, so the team requests that separately after the tests pass.